**On-demand compaction on the Claude API: supported models**

On-demand compaction lets an application request a conversation summary with the `compaction` parameter. On the Claude API it is in beta through the Messages API, with the `compact-2026-09-04` header. The supported models are Claude Fable 5.2, Claude Mythos 5.2, Claude Fable 5.1, Claude Mythos 5.1, Claude Fable 5, Claude Mythos 5, Claude Mythos Preview, Claude Opus 5.6, Claude Opus 5.5, Claude Opus 5, Claude Opus 4.8, Claude Opus 4.7, Claude Opus 4.6, Claude Sonnet 5.6, Claude Sonnet 5.5, Claude Sonnet 5, Claude Sonnet 4.6, and Claude Haiku 5.5.